The report-builder skill in Anthropic's Small Business plugin pulls data by dispatching every data source call in a single parallel batch. The file `reference/data_sources.md` holds the mapping from each metric to the tool that supplies it. When one of the connectors returns an error or comes back empty, the skill has Claude record that and move on. Its rule is never to block the whole report on one bad connector.